After an Owner archives a replaced beta MCP tunnel in Claude Enterprise, each Helm install of that tunnel still has a credential to clean out of the cluster. What needs deleting is the old install's Secret, using a command that avoids the new install's name, `mcp-tunnel-3`. By default, both the Secret and its namespace are called `mcp-tunnel`.